A corporate development manager has settled on a peer ratio, but his boss wants a dollar figure per share. The initiating-coverage skill's valuation reference, in the equity-research plugin of Anthropic's anthropics/financial-services repository, shows how to apply a trading multiple to a target company. He multiplies the target's metric by the selected multiple to get implied enterprise value, subtracts net debt (total debt less cash) to get equity value, and divides by shares outstanding. The reference's example uses next-twelve-months (NTM) EBITDA:

```
Target Company NTM EBITDA = $500M
Selected EV/EBITDA Multiple = 11.0x
Implied Enterprise Value = $500M × 11.0x = $5,500M

Less: Net Debt = $1,000M
Equity Value = $4,500M

Shares Outstanding = 100M
Implied Price Per Share = $45.00
```